Step 1 of the `fraud-detection` skill in anthropics/healthcare is loading the payer's claims. The skill tells Claude to open by asking "Where do your adjudicated claims live?" and then follow `LOAD-CLAIMS.md`, which leads Claude and the user to a populated `$CLAUDE_HEALTHCARE_DATA/fraud-detection/data-cache/corpus.duckdb`. If the user already has a `.duckdb` file with the canonical tables from `claims-schema.sql`, it is used directly. Claude then drafts a brief listing the corpusDb path, quarter and line of business, and confirms scope.